**Our Claude Code plugin includes a hook and a local MCP server. Will Anthropic's directory accept it?**

That depends on whether your organization is Verified. When the submitting organization isn't Verified, the directory (the catalog that users browse on claude.ai and in Cowork) refuses plugins that contain certain components. A hook and a local MCP server are two examples of such components, and they aren't necessarily the only ones, so check which components your organization can include.

An unverified organization has two options. You can take those components out before submitting, or you can skip the directory and publish through your own marketplace, which is a `.claude-plugin/marketplace.json` file in a git repository.